### Why do I see "Tunnel token" instead of a banner?

*Responding to a compromised MCP tunnel. The steps mention a banner and a Beta token, and my tunnel's page has neither, only a Tunnel token with a rotate option.*

That's how the page looks when a Claude Enterprise organization doesn't have access to MCP tunnels: a **Tunnel token** appears in place of the banner or **Beta token**. What you can do with that token decides your path:

| What the Tunnel token allows | Steps to follow |
|---|---|
| Showing its value | The steps for "This is a beta tunnel" |
| Only rotating it | The steps for a **Beta token** |

If rotating is truly all you can do, use the **Beta token** steps. If you can also show the value, use the other set.